Configuration, for MCP tunnels in Claude Enterprise, means two groups of settings: proxy settings and chart values. The proxy is the component whose image is `tunnel-gateway` in the current release, and Helm upgrade commands use a file called `values.yaml`. A `3.0.0-alpha` release of the chart uses different values and image names, so an organization on such a release contacts its Anthropic account team for steps before creating a token or upgrading.